An existing WordPress repository, whether it holds a plugin or a theme, can be brought up to the standard of wordpress-plugin-boilerplate. According to the Claude marketplace listing, the additions include a deploy workflow that can be switched on or off, automatic versioned releases and ignore files, and that list is partial. The command that does this is adopt, from the WP Repo Standard plugin:

```
/wp-repo-standard:adopt
```